**`CLAUDE_CODE_DISABLE_FAST_MODE`**

`CLAUDE_CODE_DISABLE_FAST_MODE` is the Claude Code environment variable that disables fast mode, and it does so when its value is `1`. On macOS, Linux or WSL, export it before launching `claude` to cover the current terminal session. Adding the same `export` line to `~/.bashrc`, `~/.zshrc` or your shell's profile file sets it for every session.

```bash
export CLAUDE_CODE_DISABLE_FAST_MODE="1"
claude
```